# Worked example: stopping a looping `UserPromptSubmit` hook (TypeScript Claude Agent SDK)

A developer registers a hook, a callback run by the Claude Agent SDK, on the `UserPromptSubmit` event. It spawns subagents, and the run never ends.

**Step 1: cap the spawning.** The hook runs again each time a background subagent reports back. A shared counter limits how often it spawns, and the application resets the counter when it sends the user's next prompt. Below, `spawnSubagents()` is the developer's own function and the cap of 1 is their choice.

```typescript
let spawnCount = 0;

const fanOut: HookCallback = async (input, toolUseID, { signal }) => {
  if (spawnCount >= 1) return {};
  spawnCount++;
  await spawnSubagents();
  return {};
};

spawnCount = 0; // reset before sending each new user prompt
for await (const message of query({
  prompt: "Analyze this codebase",
  options: { hooks: { UserPromptSubmit: [{ hooks: [fanOut] }] } }
})) {
  console.log(message);
}
```

**Step 2: check nested queries.** Inside `spawnSubagents()`, the developer finds a `query()` call that reuses the outer options and so registers `fanOut` again. That is a second route to an endless loop, fixed by omitting the hook from the inner call's options.

**Step 3: report the cap.** The developer wants the model to know when the limit is reached. `systemMessage` is the wrong field, since it addresses the user; `additionalContext` is what passes context to the model.

**Step 4: inform the application.** From Claude Code v2.1.227, a hook's `systemMessage` can surface in the message stream as an `SDKInformationalMessage`, but that depends on the event. To see the hook's decisions reliably, the developer logs them separately; a dedicated output channel would also work.